**Giving Claude background before the first question**

A data analyst named Tomasz keeps a short notes file describing which tables are being migrated this week. He copies it into the chat each morning, and on days he forgets, Claude lacks that background.

Claude Code can deliver the text through a SessionStart hook, a command that runs when a session starts or resumes. The hook's `additionalContext` output field is a string that goes into Claude's context at the start of the conversation, ahead of the first prompt.

Since context is all Tomasz wants to add, he can skip JSON entirely. Claude Code adds the plain-text stdout of a SessionStart hook to Claude's context, so printing the notes is enough:

```bash
#!/bin/bash
echo "This week: migrating the orders and refunds tables."
```

If he later wants to set a title as well, he would return JSON with both `additionalContext` and `sessionTitle` in `hookSpecificOutput`.